An online bike shop's support agent has a long set of standing instructions on tone and returns. During a chat, the developer wants to add that a weekend sale has started, and fears this will wipe out those instructions. Their draft code resends the whole prompt with the new line attached.

Resending is not needed in Claude Managed Agents (beta). On a model that supports mid-conversation system messages, the server appends the content of a `system.message` event to the session's system context as a `role: "system"` turn. It does not replace the top-level system prompt. That prompt is set by the `system` field on the agent definition, named `System` in C# and Go and `system_` in Ruby.

So the event carries only the addition, shown here in Python:

```python
client.beta.sessions.events.send(
    session.id,
    events=[
        {
            "type": "system.message",
            "content": [{"type": "text", "text": "The weekend sale has started."}],
        },
    ],
)
```